**Q: `openshell sandbox exec` hangs forever in my script. `--timeout` does nothing. Fix?**

Redirect its standard input by adding this to the end of the command:

```
</dev/null
```

When stdin is not a terminal, NVIDIA OpenShell's `sandbox exec` reads stdin to the end before it sends the request. A script can hand it an inherited pipe that stays open, and the command then blocks forever without `--timeout` firing. The `openshell/on-work.sh` script in the anthropics/claude-quickstarts self-hosted sandbox demos adds `</dev/null` to its `pgrep` call for this case. According to that demo's runbook, the other `openshell` subcommands do not read stdin, so they don't need the redirect.